When a batched Claude request has no reply, one of three things happened: it hit an error, it was canceled or it expired. Handling differs by case. Expired requests should be submitted again, so their IDs are worth collecting, while errors come with details to inspect through `failed.error().error()`. For each `MessageBatchIndividualResponse` from the Message Batches API, the Anthropic Java SDK separates the cases as `response.result().expired()`, `response.result().errored()` and `response.result().canceled()`, all tested with `ifPresent`.

```java
// toResubmit is a List<String>
response.result().expired().ifPresent(expired -> toResubmit.add(response.customId()));
response.result().errored().ifPresent(failed -> System.err.println(failed.error().error()));
response.result().canceled().ifPresent(canceled ->
    System.err.println(response.customId() + " was canceled"));
```